**Q: My manager wants our Claude API eval boiled down to "variant B scored 4 points higher." Is that a fair summary?**

It leaves out half the decision. Pass rate alone rarely answers what people want to know, which is what quality they can get for what cost and latency. Give each variant (each model, prompt or configuration being compared) its quality score with cost and latency right beside it, and lead with absolute numbers. That makes the quality-vs-cost and quality-vs-latency trade-offs visible instead of implied. Before sending the table, check that every performance figure reflects the model under test and not the rig around it, meaning the runner code that makes the calls.